**When a tool is missing from the Claude Desktop connector directory**

A service that doesn't appear in the connector directory of the Claude Desktop Code tab can still be connected to Claude. Since the connectors in that directory are MCP servers that come with a graphical setup flow, one option is to skip the directory and add an MCP server manually. The second option is to create a custom connector.